**Q: I run a platform team. When Rakuten moved to Claude Managed Agents, what was the plan for the engineers who had been building its agent infrastructure?**

Yusuke Kaji, Rakuten's General Manager of AI for Business, said that their talent could be redirected. With Claude Managed Agents, Anthropic's APIs for cloud-hosted agents, taking care of scalability and reliability, managing the agent execution layer stopped being Rakuten's core objective. Kaji named two things that actually differentiate Rakuten and that the same engineers could turn to. The first was the agentic experience itself. The second was the safe, governed integration of agents with corporate systems. He added, "We see value in accomplishing things in a week rather than a year."